Finding the member whom a new usage credit spend limit targets takes the right field in the Claude Compliance API feed (`GET /v1/compliance/activities`). On an `extra_usage_spend_limit_created` record, take `spend_limit_id` and use it to look up the target member. Reading the user ID on that record would point to the wrong person, because it names the admin who carried out the action. That admin-identifying field is `user_id`, and it is deprecated.